Applying to the Anthropic verification program that covers an organization's use case, such as the Cyber Verification Program, is the way to request certain restricted Claude models. Without that verification, the organization cannot use them. This limited availability applies to Claude Mythos 5, Claude Mythos 5.1 and Claude Mythos 5.2, all three of which have listed prices on the Message Batches API.